Preparing a lecture on how AI programming tools evolved, a computer science instructor wants a practitioner's account of which model releases mattered and what actually got better.

Michael Truell, co-founder of the AI coding platform Cursor, gave one in a Q&A with Anthropic. He named Claude Sonnet 3.5, then Sonnet 3.7, then Sonnet 4 as big step-ups. By his account they improved in intelligence, and also in the UX (user experience) of the model, its personality, and its ability to write clean code. He ranked one change above the rest: "The most important one was the ability to take action and take on whole tasks instead of just answering queries." The instructor builds the lecture around that distinction between answering a question and completing a task, and credits the ranking to Truell.